An impact investor running a small fund wants stronger data and AI skills on her team and asks whether a peer organization helps with that. Pacific Community Ventures (PCV), a Bay Area community development financial institution (CDFI), runs a program called the Radiant Data Hub. Chief Data Officer Sachi Shenoy, who oversees it among other programs, told Anthropic in June 2026 that its mission is to augment the data and AI capabilities of other mission-driven investors. The Radiant Data Hub focuses on peer CDFIs, so a fund of another kind is outside its main audience. Shenoy said, however, that PCV is open to working with others if they are doing similar, mission-aligned work, and she named the organization Sheconomy as a recent example.